`update()` under `client.beta.organization.ip_allowlist` in the Anthropic Python SDK replaces an organization's IP allowlist through the Claude Admin API (beta):

```python
client = anthropic.Anthropic()

allowlist = client.beta.organization.ip_allowlist.update(
    ip_ranges=["198.51.100.0/24", "203.0.113.0/24", "2001:db8::/48"],
    ip_ranges_version="09b7842f4c2732d8848f1d4c2fa72b037903aaa8568c48d3db55a3c7bed395a8",
)
```

Each range must be written in the allowlist's entry format. The call saves either all of its changes or none, and it returns the new list, sorted as text, together with a new `ip_ranges_version`.